# Code review: an agent definition for Claude Managed Agents in Python

The change under review creates an agent with the Anthropic Python SDK for Claude Managed Agents, a beta feature, on the Claude API.

```python
from anthropic import Anthropic

client = Anthropic()

agent = client.beta.agents.create(
    name="Coding Assistant",
    model="claude-opus-5-6",
    system="You are a helpful coding assistant. Write clean, well-documented code.",
    tools=[
        {
            "type": "agent_toolset_20260401",
            "configs": [
                {"name": "web_search", "enabled": False},
                {"name": "web_fetch", "enabled": False},
            ],
        },
    ],
)

print(f"Agent ID: {agent.id}, version: {agent.version}")
```

**Scope.** The pull request title says "run the coding agent," but this code only defines one. An agent consists of the model, system prompt, tools, MCP servers, and skills. The running instance that performs a task and generates outputs is a session, which lives within an environment. Of the four workflow stages, this covers creating the agent. Setting up an environment, starting a session, and streaming responses remain.

**Model.** `claude-opus-5-6` is supported. If the value becomes configurable, validate it against the supported set: `claude-fable-5-2`, `claude-mythos-5-2`, `claude-fable-5-1`, `claude-mythos-5-1`, `claude-fable-5`, `claude-mythos-5`, `claude-mythos-preview`, `claude-opus-5-6`, `claude-opus-5-5`, `claude-opus-5`, `claude-sonnet-5-6`, `claude-sonnet-5-5`, `claude-sonnet-5`, `claude-haiku-5-5`, `claude-haiku-4-5-20251001`, `claude-opus-4-8`, `claude-opus-4-7`, `claude-opus-4-6`, `claude-sonnet-4-6`, and `claude-opus-4-5-20251101`.

**Credentials.** `Anthropic()` takes no key here, which is fine. After `ant auth login`, the SDK picks up the signed-in credentials by itself, provided `ANTHROPIC_API_KEY` is not set.

**Alternative.** The author could also have Claude Code set up the agent by entering `/claude-api managed-agents-onboard`.